**Q: We have several clients who share a surname. My understanding is that the Claude for Financial Advisors portfolio review makes me pick rather than guessing. Correct?**

Correct. The portfolio-rebalance-review skill in Anthropic's Claude for Financial Advisors plugin has a disambiguation rule: Claude confirms which household is meant before pulling any data. If a name search returns more than one match, Claude is to show you the candidates and ask which one you mean before proceeding. The skill states it flatly: "Never proceed on a name match alone." The rule is not particular to portfolio reviews, since every other skill in the plugin confirms the household in the same way.